# How to look up a file's name, type and size with curl (Claude API)

These steps call Get File Metadata, an endpoint in the beta files part of the Claude API, directly on `api.anthropic.com`.

**1. Prepare two shell variables.** Put your API key in `ANTHROPIC_API_KEY` and the ID of the File in `FILE_ID`. The file ID is a string such as `file_011CNha8iCJcU1wXNR6q4V8w`. It fills `file_id`, the endpoint's only path parameter, so it goes at the end of the URL.

**2. Send the request.**

```bash
curl https://api.anthropic.com/v1/files/$FILE_ID \
    -H 'anthropic-version: 2026-10-21' \
    -H "Authorization: Bearer $ANTHROPIC_API_KEY"
```

The API key is passed as a Bearer token in the `Authorization` header.

**3. Decide on optional headers.** The endpoint lists three, and each is optional:

- `anthropic-version` takes a string. The command above sets it to `2026-10-21`.
- `anthropic-beta` takes an array of AnthropicBeta values. The command above does not send it.
- `anthropic-workspace-id` takes a string. The command above omits this one too.

**4. Read the JSON.** In the example 200 response, `filename` is `document.pdf`, `mime_type` is `application/pdf` and `size_bytes` is 102400, which answers the questions of name, format and size. The same response also contains `id` (the file's ID), `type` with the value `"file"`, `downloadable` with the value `false`, `created_at`, `expires_at` and `scope`.